An engineering manager at a small startup is rolling out automated security review next week. He is tempted to spend days beforehand guessing every bogus warning the tool might raise and writing rules against each one.

The documentation for the Claude Code Security Reviewer Action recommends a different order. Its first best practice is "Start with defaults": begin with the default false positive filtering instructions, then modify them based on the false positives the team encounters. A false positive is a finding that does not represent a real vulnerability. The defaults are described as tuned to work well for most applications, and they apply whenever no custom file is provided.

So the manager runs the action without a custom file, notes which findings prove wrong, and later supplies adjusted criteria through the `false-positive-filtering-instructions` input.